The README for Enterprise Search, a plugin in Anthropic's knowledge-work-plugins repository, recommends an order for connecting tools via MCP. It suggests starting with chat, email and cloud storage, which it writes as `~~chat`, `~~email` and `~~cloud storage`. A wiki, a project management tool and a CRM are then added as needed. The README notes that connecting more sources makes search results more complete.